# Decision guide: which `httpx` edit does a module need for `anthropic` Python SDK 1.x?

In 1.x the `anthropic` Python SDK depends on `httpx2`, a maintained fork that is API-compatible with `httpx` and has the same classes and behaviour. The swap matters only where an HTTP object crosses the SDK boundary, meaning it is handed to the SDK or received from it. Ask these questions of each module.

**Does it pass only plain values?** Then no edit is needed:

```python
from anthropic import Anthropic

client = Anthropic(timeout=30.0, max_retries=3)
```

**Can the SDK's own exports cover what it needs?** `anthropic.Timeout`, `anthropic.DefaultHttpxClient`, `anthropic.DefaultAsyncHttpxClient` and `anthropic.DefaultAioHttpClient` are unchanged and already built on `httpx2`. Where they let the module remove its HTTP library import altogether, they are the preferred route:

```python
from anthropic import Anthropic, Timeout

client = Anthropic(timeout=Timeout(60.0, connect=5.0))
```

**Does it need other HTTP classes, purely for the SDK?** Replace `import httpx` with `import httpx2 as httpx`. Nothing else in the module changes.

**Does it also talk to other services with `httpx`?** Keep `import httpx`, add `import httpx2`, and convert just the SDK-bound objects.

The answers also shape the manifest. Any module that ends up importing `httpx2` directly means the package should be declared as a dependency, even though `anthropic` installs it transitively. The old `httpx` entry remains only while some non-SDK code still uses it.